One figure on the usage dashboard has dropped, and the operations manager who administers Claude Enterprise for an architecture practice doesn't know whether to send a reminder, run training or change settings. Sorting the number comes first. Claude Enterprise adoption signals are of two kinds. Breadth signals describe how many members use Claude and whether usage is taking hold: active members by group, and members returning week over week. Depth signals describe how much members rely on it: chats per active member, skills and/or projects in use, and connector use. She asks which kind her low number is, then looks where that kind of problem lives. Low breadth points to access, awareness, onboarding or expectations. Low depth points to workflow fit, governance posture or connector scope. Either way the number tells her where to look, not what she will find.